Under fast mode, Claude Platform serves the very model that a request names and changes only the inference configuration, replacing it with a faster one. A Messages API call to Claude Opus 5.5 with `speed: "fast"` is still answered by Claude Opus 5.5. Intelligence stays as it is, and so do capabilities. The differences are the output rate, up to 2.5x more output tokens per second than standard speed, and the premium pricing.